Two founders of a meal-planning startup disagree about their new assistant. One wants to write every piece himself, and the other wants to hand off as much plumbing as possible. They need to know what the real options are before arguing further.

There are three paths for building with Claude: the Messages API, the Claude Agent SDK, and Claude Managed Agents. They differ in how much control the developer keeps and how much implementation is offloaded to Anthropic. The first founder's preference points to the Messages API, where the team writes the agent loop and runs its own tools and infrastructure. His partner's points to Claude Managed Agents, where Anthropic hosts the agent loop, tool execution, and runtime. Between those sits the Claude Agent SDK, which supplies the agent loop and tool execution in a process the startup operates.